**Q: Validate says it couldn't find my repository, branch, tag, or commit. I've checked the spelling three times, and the repo definitely exists. It's private, if that matters.**

It does matter. In the developer portal for Anthropic's directory at claude.ai/directory/manage, before you've agreed to the source upload (the confirmation that a private repository's source goes to Anthropic for scanning and review), **Validate** shows only **Couldn’t find that repository, branch, tag, or commit** in three situations: your GitHub account isn't connected, it can't see the repository, or it can't push to it. The portal doesn't confirm that a private repository exists to someone who can't see it. Check that GitHub is connected in the Claude organization you're submitting from and that the connected account can push to the repository.